An operations analyst at a staffing firm is writing a short guide for colleagues who use several Claude plugins. He wants a simple way for them to tell which tools come from the sales phone and texting plugin, Allo.

The names settle it. Every tool that the Allo plugin's listing on the Claude marketplace names begins with the prefix `allo_`. Some examples from that list:

```
allo_crm_search
allo_get_me
allo_get_calendar
allo_get_call_flow
allo_get_team_analytics
```

The rest of the listed tools follow the same pattern, from `allo_add_agent_knowledge_website` at the top of the list to `allo_get_team_analytics` at the bottom. In his guide the analyst can tell colleagues that Allo's listed tools all start with `allo_`, and point them to claude.com/marketplace/plugins/allo for the list.